**A teammate's offboarding script archives an agent's vault as its way of "revoking access." We use grants on self-hosted Claude Managed Agents. Is that sound?**

No, take that step out. With workload authorization grants (beta), a `wag` credential in a vault has your server obtain an OAuth access token for the agent. If that credential or its vault is deleted or archived, running sessions keep calling the MCP server, using another credential or no credential at all. Leave the credential and the vault in place. Access is stopped elsewhere: remove the MCP server's entries and toolsets from the agent and its subagents, have the authorization server refuse them and revoke their tokens, restart your servers, and revoke other vault credentials for that MCP server where they were issued.